**Claude in Chrome, unlimitedStorage permission: what's it for?**

Chrome sets normal limits on how much data an extension can keep locally. The `unlimitedStorage` permission lets Claude in Chrome, the browser extension for paid Claude plans, store more local data than those limits allow, such as complex instructions for a detailed workflow. You need to grant it to install and use the extension. It is distinct from the similarly named `storage` permission, which is also required: `storage` lets Claude save your preferences so they are still there after you close and reopen the browser, while `unlimitedStorage` covers going beyond Chrome's usual cap for extensions.